A lower total cost of ownership for software development is one outcome Anthropic forecasts as coding agents are adopted. The expected drivers are added engineer capacity from agents, shorter project timelines, and better return on investment from reaching value faster. Anthropic states this prediction as "Economics of software development shift" in Trend 6 of its 2026 Agentic Coding Trends Report.